A nonprofit directory holds a large table of organizations with missing details. Its developer planned a hand-written scraper and a queue to fill the gaps, plus a second script to check whether old grant guides are still accurate.

Batch processing with server tools on the Claude API matches both jobs. Server tools are the ones Anthropic runs, including web search, web fetch and code execution, and all of them work in batches. Three workloads are common: adding information from the web to a dataset, comparing many documents with current sources, and running analysis code across many files.

The directory's table is the first kind, and the grant guides are the second. Each row or guide can become a batch request with the needed server tool enabled. A response that ends with `stop_reason: "pause_turn"` reached the loop's per-turn iteration limit, and a follow-up request containing the returned content continues it.